**`BetaCompactionConfig` (Claude beta Messages API)**

`BetaCompactionConfig` is the object in the Claude beta Messages API that compacts the whole conversation. What comes back is a signed `compaction` block, returned alone, which summarizes the conversation's messages. A later request sends that block back as the first item in `messages`, where it takes the place of the messages that it summarizes.